Design variety from one run to the next cannot come from `temperature` on Claude Sonnet 5, where setting it returns a 400 error. A prompt step takes over that job and also gives users control:

```text
Before building, propose 4 distinct visual directions tailored to this brief (each as: bg hex / accent hex / typeface, plus a one-line rationale). Ask the user to pick one, then implement only that direction.
```

This propose-options-first pattern is the recommended route to distinct frontend directions with Claude Sonnet 5.